**`session.budget_reached` webhook**

`session.budget_reached` is a Claude Managed Agents webhook event for sessions that run with a budget. It fires once, when the session's list cost reaches its cap. The session pauses at that point with its work intact. Because the event carries the session id, a supervisor process can look up that session and decide whether to raise the budget so it continues or leave it paused. In this Python handler branch, `review_budget` is your own function.

```python
session_id = event["resource_id"]
if event["event_type"] == "session.budget_reached":
    review_budget(session_id)
```